Kristy Crabtree, the International Rescue Committee's (IRC) Global Lead of Technology for Programs, suggested that organizations choosing an AI project think beyond "the immediately shiny thing." She would have them look at the thing that is annoying and painful for staff to do. Her reasoning was that applying AI there allows staff to do more of the work they want to do. She made the suggestion to Anthropic while discussing the IRC's Burkina Faso pilot of health-data dashboards built with Claude.